**Q: Zoom meeting automation over REST: what do I need before the first call?**

A: Two things, according to the Meeting Automation guide in the Zoom plugin, the partner-built Claude plugin in Anthropic's knowledge-work-plugins GitHub repository. The first is an app, which can be either a Server-to-Server OAuth app or an OAuth app. The second is the `meeting:write` scope, the permission that the guide lists for this work. Those are the only two prerequisites it gives for automating meetings through the Zoom REST API. The guide's example requests then pass an access token in the header `Authorization: Bearer {accessToken}`. If you are unsure which app type suits your case, the plugin also has a `/setup-zoom-oauth` workflow for choosing the auth model, scopes and redirect flow.